**Q: Which skills come in the Fastly Agent Toolkit?**

Fastly's plugin in the Claude marketplace has six skills. Two are broad: one holds Fastly platform knowledge, and another covers Fastly CLI operations. The remaining four each deal with a single tool. Falco handles linting, testing, simulation and formatting of VCL. Viceroy runs and tests Compute applications locally for Rust projects, and Fastlike is a Go-based way to run Compute locally. XVCL is a transpiler for VCL that adds metaprogramming features. The full set is platform knowledge, the Fastly CLI, Falco, Viceroy, Fastlike and XVCL.